Halfway through planning a long coastal passage, a user of a sailing-route assistant gets moved from the old model to Claude Opus 5.6. The developer's idea is to begin the new model with only the last few messages. The app also has long voyages condensed into a recap, and she has allowed very little space for it.

Both choices run against steps that apply to every migration to Claude Opus 5.6, whatever the starting model. When a conversation changes models, the Messages API requests should keep carrying the full history. The handover is not a point at which to trim the thread down to its tail.

The recap relates to compaction. An app that uses compaction with Claude Opus 5.6 should leave room for long summaries, so her tight allowance needs to be loosened before the switch.